Replacing the placeholder webhook secret is the last configuration step for the claude-quickstarts Cloudflare Worker sandbox demo. The real value, which begins with `whsec_`, comes from the Console once the Worker's URL has been registered under Manage → Webhooks, and it is stored by running the command again:

```sh
npx wrangler secret put ANTHROPIC_WEBHOOK_SECRET
```

That registration is made in the workspace that holds the environment, and the event it subscribes to is `session.status_run_started`.